Analytics stopped being switched off automatically on Bedrock, Vertex and Foundry for host-managed deployments of Claude Code, the ones marked by `CLAUDE_CODE_PROVIDER_MANAGED_BY_HOST`. Separately, a stalled permission check in auto mode became distinguishable from a tool that is running, because the spinner now goes red during the stall. Both changes arrived in Claude Code 2.1.126.